Windows PowerShell 5.1 adds a byte order mark when it saves a file, and that alone invalidates a response to a Safety Case (an investigation request in Enterprise Frontier Safeguards, which is in beta). Anthropic treats such a file as no response and doesn't tell you. A duplicated key or a missing `submitted_at` also makes the file invalid without any report. To catch these mistakes, look at the Safety Case file one day after writing. If `status.type` still reads `open`, go through the rules for a valid response file and write a corrected one in its place.